**I thought Zoom's `meeting_summary:read` would let me list all the meeting summaries on an account. Doesn't it?**

It doesn't. According to the classic OAuth scopes reference in the Zoom plugin for Claude (in the `anthropics/knowledge-work-plugins` repository), `meeting_summary:read` is described as "View your meeting summaries" and has one associated API, Get a meeting or webinar summary. Listing comes with the admin version. The scope `meeting_summary:read:admin`, described as "View all user meeting summaries", covers that same Get API and adds List an account's meeting or webinar summaries. An app that needs the account's list of summaries should therefore look at the admin scope, since the plain read scope is associated only with fetching a summary. Both APIs name webinars as well as meetings.